**Q: A new hire's personal Claude account wouldn't migrate into our organization. How can I tell from the Compliance API whether the problem is on our end rather than theirs?**

Read `failure_reasons` on the `account_migration_failed` activity from `GET /v1/compliance/activities`. In those values, "target" means your organization, and four reasons start with that word:

| Value | Meaning |
|---|---|
| `target_not_enterprise_org` | The organization's plan does not accept the migration. |
| `target_membership_not_provisioned` | The member has no usable seat in the organization. |
| `target_membership_unassigned_no_seats` | The member has no usable seat in the organization. |
| `target_became_inactive` | The organization became inactive before the migration finished. |

The two membership values carry the same explanation. Because `failure_reasons` is optional, a failed activity may also arrive without the array.